A product owner at a language school has drafted a list of meeting features for an Electron desktop app that embeds Zoom. Students run it on different kinds of computers, and he is ready to promise everyone the whole list. His developer asks whether each item will really be available everywhere.

That can't be assumed. The `zoom-meeting-sdk-electron` skill in the partner-built Zoom plugin, found in Anthropic's knowledge-work-plugins repository, warns: "Feature support differs by platform/version; check module docs before implementation."

So the check comes before any code is written. For each feature on the list, the developer looks at the module docs for the platform and version of the Zoom Meeting SDK for Electron that the app will use. The skill links a Module Map at `references/module-map.md`, an Electron API Reference Index at `references/electron-reference.md`, and a Version Drift document at `troubleshooting/version-drift.md`.